To pick a model that can guide your working model, look up the working model first and read which advisors it supports. That per-executor list is exact, while the principle behind it holds only in general: the consulted model should equal or exceed two benchmarks in capability. One benchmark is the executor, meaning the model that does the task. The other stays fixed for every executor, and it is Claude Sonnet 4.6. Both the lists and the principle govern the advisor tool, in beta on the Claude API.